**New to packaging here. After upgrading `anthropic` to 1.x, `import httpx2` works even though I never installed it. Should I list it anyway? And can `httpx` go?**

The import works because `httpx2`, the maintained fork of `httpx`, arrives transitively: installing the `anthropic` Python SDK 1.x installs it as one of the SDK's own dependencies. If any of your modules imports `httpx2` directly, add it to your declared dependencies, for example as `httpx2>=2.0`. An aliased import such as `import httpx2 as httpx` counts as a direct import.

Whether `httpx` stays depends on what else uses it. Keep it declared if the project still needs it for something other than the SDK, such as calls to another service. If the SDK was its only use, remove it.